Members of a Team or Enterprise organization sometimes find that a Claude Academy course they took isn't counting toward their organization. This happens when they were signed in with a personal Claude account while taking it. Academy makes such courses easy to spot by marking each one "Personal", which tells the member that the organization isn't credited with that course.